**Code review question: my teammate's ticket for our Claude Mythos 5.2 upgrade links to a guide with Fable in the title. Did she paste the wrong link?**

She most likely pasted the right one. In the Claude Platform documentation, Claude Mythos 5.2 shares its migration guide with Claude Fable 5.2, and the combined document is titled "Claude Fable 5.2 and Claude Mythos 5.2 migration guide." A team moving from a previous Claude version to either of those two models reads that same guide, so seeing Fable named first is expected. This pairing is the only combined guide in the set: Claude Opus 5.6, Claude Sonnet 5.6 and Claude Haiku 5.5 are each covered individually.